**Who does which certificate chore on a Claude Enterprise MCP tunnel?**

*I inherited a tunnel whose certificates were generated by the setup component. How do the two certificates relate, and what's left for me to maintain?*

The certificate authority (CA) signs the server certificate, and the server certificate identifies your proxy to Anthropic. The server certificate lasts 90 days, and its renewal depends on how the Claude Enterprise MCP tunnel stack was deployed. With Helm, the chart schedules renewal. With Docker Compose, scheduling it is your job, so check whether your predecessor did. The CA lasts 5 years, and you replace it yourself, using a new setup token that an Owner creates. Requests fail if either one expires. Tunnels that use your own certificates have different upkeep.